**Context editing and the prompt cache**

Context editing on the Claude API trims a long conversation by clearing old tool results or thinking blocks that the model no longer needs. On the 5.5 models, such as Opus 5.5, it leaves earlier thinking valid. It interacts with prompt caching, the feature that stores already-seen content so later calls skip reprocessing it: each clear restarts the cache at that point, so the next call reads everything after it cold.